A product manager who asks @claude in her workspace for charts wonders whether the agent follows a fixed checklist or can bend when her data is unusual. The graphing skill in the claude-tag-data-viz plugin, part of the GitHub repository anthropics/claude-tag-plugins, answers this in a part headed "Judgement, not flags". It lists rules about label rotation, bar width, value labels, ranking, titles, legends and annotations, and introduces them with two sentences: "These are the defaults of good charts. Deviate when the data argues for it."

The rules are therefore starting points. Claude writes the plotting code itself, and the skill's `chartkit` library handles only the consistent parts: typography, color derivation from the background, the title and caption frame, and offline HTML packaging. When her data makes a case against a default, the skill has Claude depart from it.